**Sending a very long query to Salesforce**

16,384 bytes is the ceiling for a Salesforce request's URI plus headers, and a SOQL query passed in the encoded `q` parameter uses up part of it, even though SOQL itself permits up to 100,000 characters. Moving the query text out of the URI and into a POST body avoids that constraint. The claude-tag-plugins salesforce-api skill reference therefore recommends, for very long SOQL, a Bulk API 2.0 query job, created with `POST /jobs/query`.